The etoro connector is etoro's official connector for Claude, listed on the Claude marketplace. It links a user's etoro account to Claude, and once the two are connected the user can explore markets through conversation with Claude. The listing carries the tagline "Where Our Collective Intelligence Meets Your Claude."